**Q: Hi, I'm fairly new to CMake. When I compile my Zoom Video SDK project on Linux, I get "zoom_video_sdk_api.h: No such file or directory". How do I tell the build where that file is?**

You list the header folders in CMake's `include_directories` command, which sets the directories searched for included headers. The Zoom plugin, a partner-built Claude plugin in Anthropic's knowledge-work-plugins repository, treats this message as a header include error on its "Common Build Errors" page for the Video SDK on Linux. Its solution adds two paths: the project's `include` folder and the `zoom_video_sdk` folder inside it.

```cmake
include_directories(
    ${CMAKE_SOURCE_DIR}/include
    ${CMAKE_SOURCE_DIR}/include/zoom_video_sdk
)
```